The developer of a museum audio-guide chatbot keeps a cost spreadsheet with one "input" column and a price he remembers from last year. Since the app began reusing its long exhibit catalog across calls, the sheet no longer matches the bill.

With Claude prompt caching, cached tokens are priced apart from regular input, so the sheet needs separate columns. Cache writes cost 1.25x the input rate for the 5-minute duration and 2x the input rate for the 1-hour duration. Cache reads cost a fraction of base input, and that fraction differs by model, so no single figure fits every model he might use. Output keeps its own rate.

The `/claude-api cost-optimize` workflow takes the current rates and multipliers from the pricing page, never from memory. He should look up the values for the exact model the chatbot calls.